**Q: I'm worried about three things in my branch: stale comments, thin tests, and errors that get swallowed without anyone noticing. Which PR Review Toolkit agents cover those?**

The plugin has one agent for each. For comments, comment-analyzer verifies comment accuracy against the code, identifies comment rot (comments that have become outdated or misleading) and checks documentation completeness. For tests, pr-test-analyzer reviews behavioral test coverage, identifies critical gaps and evaluates test quality. For swallowed errors, silent-failure-hunter finds silent failures, reviews catch blocks and checks error logging. All three can be launched through the plugin's `/pr-review-toolkit:review-pr` command, whose matching review aspects are `comments`, `tests` and `errors`.